**Decision guide: checking permission setups against Claude Code 2.1.299**

Claude Code 2.1.299 changed what some rules and hooks can allow or block. Find the case that matches your setup.

**Do you allow MCP (Model Context Protocol) servers with a short rule?** A rule now covers only the server it names. If `mcp__a` was letting through servers called `a__b` or `a_`, it no longer does. Write one rule per server as `mcp__<server>__*`, giving the whole normalized name.

**Does an agent list MCP tools under `tools:`?** The list takes the named server's tools and no other server's. If the server's name contains `__`, use `mcp__<whole name>__*`.

**Does a hook approve prompts in a Cowork cloud session?** In auto mode, a `PermissionRequest` hook has lost the ability to approve shell commands or subagents. Expect those prompts to wait or be denied.

**Do you use Claude in Chrome in a Cowork cloud session outside auto mode?** An action on an approved site that the safety classifier flags now comes to you as a question where it used to be refused. The exception is when managed settings apply.

**Do you screen prompts with a `UserPromptSubmit` hook?** The hook now runs ahead of skill and custom slash command expansion. A blocked prompt therefore never runs its embedded shell commands.

**Is that hook declared in a skill's own front matter?** It does not run on the prompt that invokes the skill. Its first run is on the following prompt.